Hiding or deleting an Instagram comment, replying to one, answering a reply on Threads and responding to a Google review are tasks that a Claude user can carry out through Windsor.ai. The Claude marketplace lists these abilities under one plugin for organic social media, Windsor.ai for Social Media.